**Q: My manager asked for a quote on the self-hosted version of Claude Managed Agents by Friday. Who do I go to for the numbers?**

Go to your Anthropic account team. They are the contact for pricing on self-hosted Claude Managed Agents.

For background when you talk to them, Anthropic's published pricing for Claude Managed Agents has two parts: tokens, charged at each model's regular rates, and session runtime, charged at $0.08 USD per session-hour while a session is `running`. For the self-hosted option, get the figures from the account team before you put a number in front of your manager.